Transcripts from sessions started or last continued in the Code tab of Claude Desktop don't age out by default: Claude Code retains them however old they get. An organization's configuration can override this. With `cleanupPeriodDays` from managed settings in effect, or with the HIPAA configuration applying to the sessions, for instance, Claude Code disregards any limit and removes them after `cleanupPeriodDays`. Otherwise, the way to cap their age is the `desktopSessionCleanupPeriodDays` setting, subject to its version requirement.